Ibrahim runs long code review sessions with an agent and has set it up to drop old material as the conversation grows. He cannot tell whether anything was ever dropped, so he has been guessing from how long the transcript looks.

What he configured is context editing, which manages Claude's context automatically. One of its strategies, `clear_tool_uses_20250919`, clears old tool results when the context grows large. The Claude Cookbook's Python notebook on memory and context management with Claude Sonnet 4.6 supplies a helper that makes the clearing visible: `print_context_management_info()`, defined in `demo_helpers.py`.

```python
from memory_demo.demo_helpers import print_context_management_info
```

The function displays context clearing statistics, including the tokens saved and the tool uses cleared. Those numbers show Ibrahim when context editing triggers, which replaces his guesswork with a printed report.